**Self-check quiz: predicting what `user.interrupt` does in Claude Managed Agents**

In a Managed Agents (beta) multiagent session, a coordinator on the primary thread delegates to subagents in child threads. Predict each result, then read the answer.

**1.** Three subagents are running and one older thread is archived. A Python client sends:

```python
client.beta.sessions.events.send(session.id, events=[{"type": "user.interrupt"}])
```

*Answer:* All three subagents and the primary thread are interrupted. Without `session_thread_id`, the event covers every non-archived thread. Stopping a single subagent requires that field. If dynamic workflows are on, open workflow runs and their threads follow their own interrupt rules.

**2.** The interrupt names a child thread that is idle with `budget_reached`.

*Answer:* Nothing happens. The same holds for a thread idle with `end_turn`.

**3.** The interrupt names a thread that has been terminated.

*Answer:* The request fails with a 400.

**4.** The interrupt names an ordinary child thread blocked on `requires_action`, meaning it waits on a pending tool call.

*Answer:* Each pending call is closed with an error tool result. A workflow run's thread in this position is handled under the dynamic-workflow rules instead.

**5.** Dynamic workflows are on, a run is open, and the interrupt names the primary thread in the hope of leaving the run alone.

*Answer:* Naming the primary thread buys no such isolation. Open runs and their threads receive the same treatment as under an interrupt with no `session_thread_id`.

**6.** A session on a self-hosted environment shows `idle` after its worker hit a memory-store mount error on the work item it had claimed.

*Answer:* This idle session does respond. The interrupt re-queues the failed work, and the next worker claim retries it.